**Both controls read `disabled` on our Google Cloud project, yet the Claude API still lists a key and a bucket. Shouldn't they be empty?**

Those are retired entries, which a disabled control can still list. A 200 response from the beta Get Google-Managed Project Data Controls endpoint, for Claude on Google Cloud's Agent Platform, has five top-level fields: `cmek` (customer-managed encryption keys), `project_number`, `storage`, `type` and `updated_at`.

```json
{
  "cmek": {
    "retired_keys": [
      {
        "expires_at": "2019-12-27T18:11:19.117Z",
        "external_key_id": "ekey_01SDCCSbTxrXDpWc1phhtcfK",
        "region": "us"
      }
    ],
    "type": "disabled"
  },
  "project_number": "123456789012",
  "storage": {
    "retired_buckets": [
      {
        "bucket_name": "bucket_name",
        "expires_at": "2019-12-27T18:11:19.117Z",
        "project_number": "project_number",
        "region": "us"
      }
    ],
    "type": "disabled"
  },
  "type": "google_managed_project_data_controls",
  "updated_at": "2019-12-27T18:11:19.117Z"
}
```

`retired_keys` and `retired_buckets` hold what a region has retired, earliest `expires_at` first.